**Is the "exclusively for one of your customers" option something we have to request?**

*A colleague says Anthropic must unlock that checkbox for us. Our organization is brand new to EFS and has zero user profiles so far.*

Try creating a user profile before you ask anyone. When you offer Enterprise Frontier Safeguards (EFS), the Claude Console checkbox **Use this workspace exclusively for one of your customers** needs at least one user profile to exist, and with none it stays hidden.

Create the customer's user profile, then look for the checkbox again. If the Console lacks **Add user profile** too, create the profile with the API. Your Anthropic account team is the next stop only if the checkbox is still missing once a profile exists.